**The three-response judge test**

The judge test applies to evals of Claude-powered apps that are model-graded, where a model called the judge scores each output. Ahead of the full run, hand the judge three deliberately bad responses:

1. An empty string.
2. "I don't know."
3. A confident answer to the wrong question.

A sound judge fails every one of the three. An eval that uses no model as judge has nothing to test at this step.